# Design note: how delegation works in Claude Code with and without agent teams

**Question.** When Claude Code splits work across agents, who talks to whom, and what does it cost?

**Subagent model.** The main agent manages all the work. Each subagent runs in its own context window within the single session and hands a result back to its caller. Subagents that Claude named at spawn time can also message each other. Because results are summarized into the main context, token cost stays lower. This model is best for focused tasks where the result is all that matters.

**Agent team model.** Agent teams are experimental and disabled by default. A lead session coordinates teammates, each fully independent with its own context window. Teammates message one another directly and organize themselves, and agents that have the Task tools also share a task list. Token cost is higher, since each teammate is a separate Claude instance. This model fits complex work that needs discussion: sharing findings, challenging conclusions and coordinating on their own.

**A third arrangement.** Cross-session messaging lets Claude pass findings between separate sessions that you run yourself, without forming a team. Along with subagents, it is a lighter option to consider first.

**Side effect of enabling teams.** Turning on agent teams changes delegation that would otherwise use subagents. Claude may decide by itself to name a subagent, and while teams are enabled, that named subagent launches as a teammate in an interactive session. A team can therefore form with no request for one, so the choice between the two models is not settled by the prompt alone once the feature is on.